**Starting work without picking chat or Cowork**

Someone who wants to start a task in the Claude apps without choosing a mode up front is describing the unified Claude experience. There, no choice between chat and Claude Cowork comes before the work, because both share the same conversation. Team and Enterprise users get it only where **Chat and Cowork unified** is on, while it is also available on Pro, Max, and Ultra plans.